The GL Reconciler managed-agent template in Anthropic's anthropics/financial-services repository does not write to a system of record. It finds breaks between the general ledger and subledger and produces an exception report for controller sign-off, but ledger adjustments require human approval outside the agent. The template's README states this limit under the label "Not guaranteed".